**Why the tunnel release check can stop after one line**

A single `Verified` line followed by an exit means the chart of a Claude Enterprise MCP tunnel release passed and the next artifact, `tunnel-gateway`, did not. The loop body explains it, where `"$@"` holds the cosign identity options and `$REF` is the chart, gateway, or client reference:

```bash
cosign verify "$@" "$REF" > /dev/null &&
  cosign verify-attestation --type slsaprovenance1 "$@" "$REF" > /dev/null &&
  echo "Verified $REF" || exit 1
```

Any failed check triggers `exit 1`. Such a release must stay undeployed. Only when the verification script prints three lines may you deploy by the digests or copy the release into a private registry.